The monitoring script at a ski-resort operator sends a `curl` request to every new service URL before anyone calls it live. This week's addition is `https://lifts.abc123.tunnel.anthropic.com/mcp`, the address through which staff will ask Claude about lift schedules stored on an internal server.

That check can't validate this URL. The address belongs to an MCP tunnel in Claude Enterprise, which makes a private Model Context Protocol (MCP) server usable from claude.ai. `abc123.tunnel.anthropic.com` is the tunnel domain, and `lifts` is the name of the route to the server. Requests to a tunnel domain can come only from Claude, which rules out `curl` and a browser tab alike.

The test has to run from Claude. An Owner adds the URL as a connector under **Organization settings > Connectors** in claude.ai, and a member then asks Claude a lift-schedule question that uses the connector.